**I thought installing as `name@marketplace` always pulled a fresh catalog in Claude Code. Are there times it doesn't?**

There are several. With `/plugin install` or `claude plugin install`, Claude Code normally refreshes the named marketplace before looking up the plugin, but it skips that step when:

* The marketplace was added from a local `file` or `directory` source, or is defined inline in settings with a `settings` source
* A seed directory supplies the marketplace
* The marketplace was refreshed within the last 30 seconds
* `CLAUDE_CODE_DISABLE_NONESSENTIAL_TRAFFIC` is set
* Managed settings block the marketplace

The last case goes further than the others, because Claude Code refuses the install as well as skipping the refresh.